A video producer for an online cooking school is briefing a developer. She cares about picture resolution and frame rate in the Zoom feed her team will process, and she asks which part of the integration controls those settings and delivers the footage.

In Zoom RTMS that is the Phase 2 media WebSocket, the data plane. The RTMS connection architecture reference in the partner-built Zoom plugin (anthropics/knowledge-work-plugins) says this connection carries the actual audio, video, transcript, chat and screen share data.

It has three responsibilities. Media configuration sets audio and video parameters such as codec, resolution and fps. Media streaming means receiving binary media data. Heartbeats (msg_type 12/13) keep the connection alive. Authentication and start/stop commands belong to the other connection, the Phase 1 signaling WebSocket, so the producer's resolution and frame rate requests go into the developer's media socket code.